A finance partner at a small agency asks the developer how much the overnight browser agent could spend if it keeps asking the stronger model for advice. The developer wants a firm limit to point to.

The agent uses the Claude API's advisor tool (beta), which lets an executor model consult a higher-intelligence advisor model mid-generation. Anthropic's May 13, 2026 computer use guidance gives two ways to limit consults.

The `max_uses` control caps advisor calls per request, which helps bound the worst-case cost. The second limit lives in the harness, the developer's own code around the agent loop. A Claude Opus 4.7 advisor bills at Opus 4.7 rates for each consult, so on very long sessions Anthropic suggests a conversation-wide cap that stops offering the advisor after some number of uses. When dropping the tool, strip earlier advisor `server_tool_use` and `advisor_tool_result` blocks from history, or the API returns a 400.